# Header, body or argument: placing settings in a Claude request on Amazon Bedrock

Four settings travel with a call to Claude on Amazon Bedrock's `bedrock-runtime` endpoint: the API version, the model ID, any beta names and each beta's parameter. Their position depends on the client. The Anthropic SDK and the `ant` CLI reach this endpoint through Bedrock's InvokeModel API, and Boto3 (an AWS SDK for Python) exposes that API as `invoke_model`.

| Setting | Client | Position |
|---|---|---|
| API version | Boto3 | JSON body: `"anthropic_version": "bedrock-2023-05-31"` |
| API version | Anthropic Rust SDK, models numbered 4.6 or lower | `.default_header("anthropic-version", "bedrock-2023-05-31")` |
| Model ID | Boto3 | `modelId` argument, outside the body |
| Beta names | InvokeModel | `anthropic_beta` array in the body |
| Beta names | Anthropic Python SDK | `betas=[...]` on `client.beta.messages.create` |

**Version.** A Boto3 caller writes the version beside `max_tokens` and `messages`, and the Anthropic SDK's default version has no effect on that request. Rust sets a default header on the builder, before `.build()?`, and the line is required for Claude models numbered 4.6 or lower:

```rust
let client = bedrock::ClientBuilder::from_env()
    .region("us-west-2")
    .default_header("anthropic-version", "bedrock-2023-05-31")
    .build()?;
```

Credentials for `from_env()` come from the default AWS providers, for example `~/.aws/credentials` or the `AWS_ACCESS_KEY_ID` and `AWS_SECRET_ACCESS_KEY` variables.

**Betas.** InvokeModel doesn't read beta names from a header. The Python SDK moves whatever is listed in `betas` into the body. A beta is sent as a pair made of its name and its parameter. Compaction on demand, which summarizes a conversation, uses `betas=["compact-2026-09-04"]` with `compaction={"type": "summarize"}`. Switching to some other beta means replacing both halves of the pair.